Unthread is an entry in the plugins section of the Claude marketplace, found at claude.com/marketplace/plugins/unthread. The listing carries the tagline "Manage and automate your support tickets". It also includes an "Add to Claude" link, so a person who wants to use Unthread with Claude can add it from that same listing page.